**Q: Since we deployed `managed-mcp.json`, `claude --chrome` quits at startup. I enabled the override in server-managed settings and it still quits. Why?**

With `managed-mcp.json` (the fixed MCP server set) present, a user who could otherwise run Claude in Chrome sees Claude Code exit with:

```
Claude in Chrome is blocked by your organization's managed MCP configuration (managed-mcp.json). An administrator can allow it with allowClaudeInChromeWithManagedMcp in device policy.
```

`allowClaudeInChromeWithManagedMcp` lets the built-in Claude in Chrome server run alongside that file, but you set it in the wrong place. It counts only in managed settings on the device: an MDM profile, the HKLM registry, or `managed-settings.json`. Server-managed settings and user-writable sources have no effect.